Swahili at 97.7% and Yoruba at 95.0% are the only listed languages under the 98% line for one Claude model on zero-shot Global-MMLU, the multilingual form of the MMLU benchmark. Its other non-English results start at 98.0% for Bengali and top out at 99.2% for Spanish. Every figure is a share of that model's English score, useful for weighing its languages against one another and not for ranking models. The model is Claude Sonnet 5.6.